High-volume escalation sessions are the workload behind one macOS design for the Zoom Video SDK. In that design, agents work in a desktop app, which is integrated with internal case/ticket panels. The Zoom plugin for Claude, a partner-built plugin in anthropics/knowledge-work-plugins, lists this design among its high-level macOS scenarios under the name support command center.